Shoppers using a phone-comparison widget complain that it seems unaware of handsets announced in March 2026. The developer is puzzled, because the widget runs on Claude Opus 4.7, which was released on April 16, 2026, after those announcements.

A release date and a knowledge cutoff are different things. For Claude Opus 4.7, the reliable knowledge cutoff is January 2026. That term means the date through which the model's knowledge is most extensive and reliable. Its training data cutoff is also January 2026, so the March announcements fall after both dates. The developer can put current spec sheets into the prompt, where the 1M-token context window leaves plenty of room. Another option is Claude Opus 5.6, the current Opus model, whose reliable knowledge cutoff is October 2026.